**A refusal that arrives only after clicking Attest**

Suppose an attestation on the claude.ai Security posture page shows no warning and the **Attest** button in the dialog box can be clicked, yet the click brings a refusal about a comment. That timing points to the message "This control's attestation has a comment that this page no longer shows for your organization". It calls for the Anthropic account team before anything else. Retrying, handing the save to a colleague, and clearing the attestation first are all actions to avoid.